"Publish to org" is the button that submits a Claude plugin to an organization's library on Team and Enterprise plans. To reach it, go to Customize > Plugins and open a plugin you uploaded or created. When the organization requires review, a further step follows the click: you pick how you'd like the plugin offered (Available to install, Installed by default, or Required), add release notes for the reviewer if you want, and submit.